A developer maintains the API client for a translation service. Some translations will now be charged to the client companies' own Claude organizations, and he wonders whether every call in the codebase needs a new header.

Not every call does. The feature is Linked billing, in beta on the Claude API, and its beta header value is:

```
user-profiles-billing-2026-10-01
```

Only requests that send `billing_policy`, the body field that sets who pays, need this beta header. A translation request that sets `bill_to` to `user_profile` inside `billing_policy` charges the linked customer and must carry it. So must a request that sets `bill_to` to `self`, because that request also sends the field. Calls that leave `billing_policy` out are paid by the translation service and don't need the beta header.